**Spent all morning tweaking keep-alive and proxy settings because my Claude Managed Agents events request stalls once the headers arrive. What client option am I missing?**

None, because this isn't a client-configuration problem. The paginated call `GET /v1/sessions/{id}/events` is meant to return immediately. When it appears to hang after the headers, there are two likely causes. One is that the request really went to `GET /v1/sessions/{id}/events/stream` by mistake. That endpoint is a long-lived Server-Sent Events connection that heartbeats keep open. Log the exact URL and look for the `/stream` suffix. The other cause is a server-side stall. If the URL is the paginated one and the hang persists, report it instead of continuing to adjust your HTTP client.